**Adding a UI component for one vertical to a commerce agent**

A travel, telecom or entertainment agent can need a card that the built-in components of anthropics/commerce-agents do not include. The commerce-builder plugin's commerce-ui-tools skill describes how to add one. The model needs a tool description and an `input_schema` to see, the arguments need a `payload_model` validating that same shape, the host needs a `component` name, and the server needs an enrich hook to join in facts. All of these go into one object from `commerce_common/presentation.py`, a `PresentationExtension`.